The certificate on an internal server expires next month, and Chen, the operations engineer, plans to swap it overnight without telling anyone. That server is the one through which 200 developers sign in to Claude Code.

A silent swap doesn't suit Claude apps gateway, because the Claude Code CLI pins the gateway's TLS leaf certificate per hostname. Before rotating or renewing it, Chen should publish the new SHA-256 fingerprint beside the current one. He prints it from the new certificate file:

```bash
openssl x509 -noout -fingerprint -sha256 -in cert.pem | cut -d= -f2 | tr -d : | tr 'A-F' 'a-f'
```

After the certificate changes, developers signed in through `/login` must run `/login` again and accept the trust prompt, which shows the fingerprint's first 16 characters. If the gateway policy includes settings that need approval, they also see that approval dialog again after accepting the new certificate. Chen's announcement should mention both prompts.